A bicycle repair chatbot keeps its service manuals cached on Claude Sonnet 5.6 and moves refused conversations to a second model. After a discounted retry, the developer sees few cache creation tokens and fears the manuals never got cached, so he adds an extra warm-up call.

That call is unnecessary. The discount is fallback credit, a Claude Platform beta (header `fallback-credit-2026-07-01`) in which the retry redeems a credit token carried by the refusal. The credit moves tokens between two fields of the retry's `usage`: `cache_creation_input_tokens` is lower, and `cache_read_input_tokens` is higher by the same amount. A credit of 30,000 tokens, for example, takes 30,000 off the first field and adds 30,000 to the second. Only the bill changes. The cache is still written, so the rider's next question on that fallback model can read from it, and the warm-up call can be deleted.